**Choosing the field for configuring a Claude Code plugin's language server**

Each way of tuning a Claude Code plugin's language server has its own optional field under `lspServers`. To stop diagnostics from being pushed into context after edits, which happens by default, set `diagnostics` to `false`. Options that the server should receive in the initialize request go in `initializationOptions`, while values delivered through `workspace/didChangeConfiguration` go in `settings`. Environment variables for the server's process are set with `env`, and its arguments with `args`. For the server's workspace folder path, use `workspaceFolder`.